A developer at a furniture retailer wants the shopper to confirm a delivery slot before his tool places the order. To avoid storing anything on his side, he packs the entire cart, with full product descriptions, into the state that travels with the prompt. For large carts, shoppers chatting with Claude never see the prompt.

The prompt is an MCP elicitation request, sent by a remote MCP server in an `input_required` result during a tool call. In a Claude chat conversation, on specification version 2026-07-28, one result should stay under 32 KiB, and that size includes `requestState`. Beyond it, Claude can cancel the request without showing it, or the tool call can fail.

He should measure the whole result rather than the form schema alone, and shrink what he puts in `requestState` until the total is below 32 KiB for his largest carts.